Before upgrading her chat-widget library's runtime, a solo maintainer wants its test suite run under both the older and the newer Node.js release. Today she juggles a version manager by hand and often forgets which one is active.

A Claude Managed Agents (beta) cloud sandbox already holds both releases. Node.js 22 is the default, so plain `node` runs it. Node.js 24 is installed as well, and `source use-node-24` switches the current shell to it. An agent can compare the two in one shell:

```bash
node run-tests.js      # Node.js 22
source use-node-24
node run-tests.js      # Node.js 24
```

The switch affects the current shell. Whichever package manager the library uses is likely covered, since npm, Yarn, pnpm and Bun are pre-installed. All of this describes `cloud` environments; a self-hosted sandbox has only what your worker provides.